The Claude Platform release notes are long, and for a latency search only part of them is relevant: the entries dated since the release of the model that the code currently runs. Those entries are where a developer looks for features, models or settings that could make a Claude API application faster. The features overview page is the second place to scan for the same kind of find.